**Q: I've always put "verify twice" and "be maximally thorough" in my system prompts as cheap insurance. Any reason to drop them on Claude Opus 5?**

On Claude Opus 5 they aren't cheap. Anthropic's support-desk evaluation ran 44 tickets under system prompts that each added one older prompting habit to the same clean prompt, then measured the effect of taking it out. Deleting the "verify twice" instruction reduced the cost per ticket on Claude Opus 5 by a third. Deleting "be maximally thorough" saved nearly as much. If your prompt dates from Claude Opus 4.8 and still carries these lines, try removing them and compare cost per ticket and accuracy on your own cases.